**`tool_choice` left unset means `auto`**

`tool_choice` defaults to `{"type": "auto"}` in the Claude API. Under that value, Claude determines on each turn whether to call a tool or respond directly. A call happens when the request maps to the tool's described capability and the answer isn't already in context. This Python request to Claude Opus 5.6 states the default explicitly:

```python
import anthropic

client = anthropic.Anthropic()
response = client.messages.create(
    model="claude-opus-5-6",
    max_tokens=4096,
    tools=[{"type": "web_search_20260209", "name": "web_search"}],
    tool_choice={"type": "auto"},
    messages=[{"role": "user", "content": "What is the latest on the Mars rover?"}],
)
```